The actions offered by Ingrid's accounting server grow during the day as her team enables new ones. Users complain that they must restart their AI application to see them, and Ingrid wants her server to signal that it can announce such changes.

The Model Context Protocol (MCP), version `2026-07-28`, expresses this as a server capability returned from `server/discover`:

```json
"capabilities": {
  "tools": {
    "listChanged": true
  }
}
```

Advertising `"tools": {"listChanged": true}` says two things. The server supports the tools primitive, meaning executable functions that AI applications can invoke, and it can honor a `toolsListChanged` filter in `subscriptions/listen`.

Change notifications are opt-in, so the client has a part to play. It opens the long-lived `subscriptions/listen` stream and requests that filter. Clients that do so receive `notifications/tools/list_changed` when Ingrid's tool list changes.